Two experiments run on a museum audio-guide chatbot. One rewrites a tool's description, and the other switches web search on for some visitors. The developer wants to know how much cached content each experiment throws away.

Prompt caching in the Claude API follows a prefix hierarchy: `tools` → `system` → `messages`. A change at one level invalidates that level and everything after it.

Rewriting the description modifies a tool definition, which sits at the first level. The entire cache is invalidated: tools, system and messages. Toggling web search invalidates the system and messages caches. Toggling citations has that same effect on system and messages.

For the chatbot, the description rewrite is the more destructive change, so tool definitions are best kept identical across the turns of a conversation.